**Analytics tools that an Enterprise Admin can use but not enable**

On a Claude Enterprise plan, an Admin's access to certain usage analytics tools depends on a decision made by someone else. An Owner or the Primary Owner controls whether the tools are on or off. Once they are on, those two roles and Admins may use them, while the User role stays excluded. The tools in question are smart reports and Smart Reports MCP (beta).